**Q: Am I right that `permission_policy` has the same three options wherever it shows up on custom, MCP and default tool settings in the `anthropic_beta_bedrock_agent` data source?**

Yes. In the Anthropic Terraform provider's `anthropic_beta_bedrock_agent` data source, which describes a Managed Agents agent on Amazon Bedrock, a tool's `permission_policy` has three read-only nested attributes: `always_allow`, `always_ask` and `auto`. The same three appear under each of these paths:

- `tools.agent_toolset_20260401.default_config`
- `tools.custom`
- `tools.mcp_toolset.configs`
- `tools.mcp_toolset.default_config`

The policy is not a String. Each of `always_allow`, `always_ask` and `auto` has the type Attributes, so a full path looks like `tools.custom.permission_policy.always_ask`.